# Worked Example: Reading the Numbers in Anthropic's Graphite Case Study

Graphite, an end-to-end developer platform, uses Claude to power an AI code reviewer that catches bugs and suggests fixes. Anthropic's customer case study names Snowflake, Asana and Ramp among the companies whose engineering teams use it, and it reports several figures that measure different things.

**Step 1: Check the speed figure.** The feedback loop on a pull request (a proposed code change awaiting review) fell from 1 hour to 90 seconds. One hour is 3,600 seconds, and 3,600 ÷ 90 = 40, which matches the reported 40x speedup.

**Step 2: Separate reception from action.** The 96% figure is a positive feedback rate on the AI-generated comments. The 67% figure is an implementation rate: 67% of AI suggestions led to code changes. The first describes how the comments were received, and the second describes how often the code changed as a result.

**Step 3: Compare coverage with human review.** At the time of the case study, the reviewer gave actionable feedback on one in five pull requests, or 20%. The case study gives one in three, about 33%, as the industry standard for pull requests that receive human comments, and describes Graphite's rate as nearing it. The AI rate was still the lower of the two.

**Step 4: Note the scale.** Graphite's reviewer supported hundreds of thousands of pull requests across the company's customer base.